Changing effort partway through a conversation with Claude Sonnet 5.6, Claude Opus 5.6, Claude Opus 5.5, Claude Mythos 5.2, Claude Fable 5.2 or Claude Fable 5.1 is possible on Bedrock through the InvokeModel API. The mechanism is per-message effort, a beta feature in which a `system` message supplies the new level in `output_config.effort`. Those six models are the ones supported under the listing named Amazon Bedrock (`bedrock-runtime`).